**An HTTP 400 from a workspace role update**

When a Claude API request to change a user's workspace role fails with HTTP status 400, check `error.details.error_code` in the response body. General HTTP errors are possible on any method, so the status alone does not identify the error. The specific code that the Update Workspace Member endpoint lists for status 400 is `workspace_member_limit_exceeded`.